`/claude-api build-eval` makes an eval runnable in a project without a runner by copying `shared/evals/report/runner-scaffold.mjs` from the Claude API skill into the user's repo. An eval consists of input examples, a way to run the Claude app on each input, and a way to grade each output. The scaffold leaves one function to fill in for each of those parts: `loadCases`, `runCase` and `gradeCase`. A project that already has a runner keeps its own instead.